Customer-managed encryption keys (CMEK) let a Claude customer protect its data with a key that the customer holds. The key itself lives in the customer's own key management service (KMS). Claude does not store the key and keeps only a record that points to it. Two separate objects therefore exist, and each has its own deletion: deleting the key happens in the KMS, and deleting the record happens in Claude. These are different actions with different effects.